Switching an application from the first-party Claude API to Claude Platform on AWS leaves its model strings untouched. The client changes, for instance from `Anthropic()` to `AnthropicAWS()` in Python, but no provider prefix is attached to the model name, even though the traffic passes through AWS infrastructure. Adding `anthropic.` in front is a mistake on this service, as that form is the Amazon Bedrock convention. The correct value is the bare ID, written `claude-opus-5-6`.